**I assumed the resolved config for an MCP tool in Managed Agents only tells me whether the tool is on or off. Is that all it has?**

No, it carries more than the on/off flag. In the beta Claude Managed Agents API, the resolved configuration for one specific MCP tool is `BetaManagedAgentsMCPToolConfig`, and it has three fields. The boolean `enabled` is the flag you were thinking of. The string `name` identifies the tool, and `permission_policy` gives the permission policy for executing it. None of the three is marked optional. In the separate override type, `BetaManagedAgentsMCPToolConfigParams`, `enabled` and `permission_policy` are optional.